**Decision guide: does the MoSPI listing fit your question?**

The Claude marketplace includes MoSPI, a listing that can be added to Claude and that offers natural-language access to India's official government statistics. Three checks show whether it matches a given need.

**1. Is the question about India?** The tagline of the listing is "India's official statistics via natural language," and the datasets that it describes are Indian national datasets.

**2. Is the subject among those covered?** MoSPI's MCP server, which is the piece that connects AI assistants to the datasets, reaches economic subjects such as GDP, inflation, trade, employment and industrial production. It also reaches datasets on health, higher education, energy and the environment. A question about Indian inflation or Indian energy falls within the named subjects. A subject that is not named may still be covered, because the listing ends its list with "and more."

**3. Do you need to know which tools the server exposes?** There are four, and each name begins with a step number:

```
step1_know_about_mospi_api
step2_get_indicators
step3_get_metadata
step4_get_data
```

When the question concerns India's official statistics and the subject fits, the "Add to Claude" link on the MoSPI page in the marketplace is the way to add it.